The agent platform, designed in Step 04 of Anthropic's forward deployed engineering (FDE) playbook, has three parts: the MCP servers that connect the agent to company systems, the runtime the agent runs in, and the supporting infrastructure around them. On a first build the FDE team typically designs these alongside the use case, since they are hard to get right in the abstract. Afterward the platform should carry over, with each new agent in the same business unit building on it rather than redesigning it.